An executive assistant asked Claude for a Home Screen view of unread email with an archive button. She added it to her iPhone, but it isn't showing any messages yet.

It is waiting for her approval. A custom widget in Claude for iOS (beta on the Pro, Max, and Ultra plans) that uses a connected app, also called a connector, waits until she taps "Allow" in the Claude app. The same holds for a widget that uses her location, Claude, or an outside website. After she allows it, the widget can use them even while the app is closed.

She should read the sheet before tapping. If it says "Can read and make changes," then tapping a button in the widget can change things in the connected app, such as archiving an email.